**Q: The site just emailed me a verification code while Claude was signing in through Chrome. Do I always have to dig it out of my inbox?**

Not always. During a Claude in Chrome sign-in, Claude can search your connected apps, such as email, for the one-time code and then ask you to approve it.

The feature has limits. It works in chats and Claude Cowork tasks, and Claude Desktop must be open on macOS or Windows. It is unavailable to some organizations, including any that have enabled HIPAA.